As an agent on the Claude API grows, two things can swell the context it always carries: tool schemas and instructions. One approach handles both, which is to keep little in context permanently and fetch the detail when it is needed. For schemas, where many tools exist but few matter per request, the feature is tool search. For instructions that apply only to particular tasks, the feature is Skills.